**Is there one Claude Code channel example that has replies, sender checks and remote approvals all together?**

Yes. The full `webhook.ts` example for Claude Code channels merges three extensions into one server. A channel is an MCP server that pushes events into a Claude Code session (channels are in research preview, and Team and Enterprise organizations must explicitly enable them). The three pieces are a reply tool so Claude can send messages back, sender gating so only allowed senders get through, and permission relay so tool approval prompts can be answered remotely. The file isn't a complete project on its own, though: you still need the project setup and the `.mcp.json` entry from the basic webhook receiver walkthrough.